Clementine is a class search system launched by Syracuse University. As Chief Digital Officer Jeff Rubin described it to Anthropic, it uses Claude Opus 4.6 to query the university's enterprise data in real time through custom MCPs, and it sits on top of millions of rows of data. A student asks a question in natural language and gets back an answer that is specific to their situation.